Developability flags calibrated on clinical IgG antibodies do not carry over to other protein folds, so the binder-gauntlet skill's thresholds reference treats them as orientation and nothing more. One such set tested 137 clinical-stage mAbs in 12 biophysical assays and found the fewest flags on approved ones (Jain et al., PNAS 2017). Another, based on 242 clinical-stage Fvs, checks Fv charge symmetry, negative- and positive-charge patches, surface-hydrophobicity patches near the CDRs, and total CDR length. That second tool is the Therapeutic Antibody Profiler of Raybould et al. (PNAS 2019).